**Offering a choice among options in a Claude Code mod**

To have a user choose one item from a list, such as an output format, a Claude Code mod draws a `Select`. Each entry in `options` pairs a `value` with a `label`, and the chosen entry's `value` is the argument that the `onSelect` callback gets. The mod stores that argument in a variable of its own and passes it back as the element's `value`.

```javascript
let picked = 'md' // declared at the top of the module

Select({
  key: 'format',
  label: 'Format',
  value: picked,
  options: [
    { value: 'md', label: 'Markdown' },
    { value: 'html', label: 'HTML' },
    { value: 'txt', label: 'Plain text' },
  ],
  onSelect: (value) => { picked = value },
})
```